**Q: I assumed Enterprise Frontier Safeguards was open to any Claude Platform account, and we planned to use it in the product we sell. Is that fine?**

Both assumptions need correcting. Enterprise Frontier Safeguards (EFS) is a beta offering limited to eligible organizations. If Anthropic hasn't approved yours yet, you apply for EFS first, before accepting the terms.

Approval for EFS also doesn't automatically extend to your product. By default, EFS is for your organization's internal use only. Offering EFS to your customers takes Anthropic's approval of your company for that purpose, so without it, your use of EFS has to stay internal.